"Claude builds the what; I do the why" is how Anthropic sales leader Travis Bryant divides the work on his weekly forecast. The "why" is the commentary he adds on Monday. The "what" is a report in leadership's exact preferred layout, showing top-line metrics, top deals, movers and decliners, and a forecast snapshot rolled up from each first-line manager. It reaches an internally shared link ahead of Monday's forecast call, deployed there by a skill running in Claude Cowork.